Priya runs a small data team and has written a few helpers for Claude Code that she wants to bundle so her analysts can use them together. She does not know how such a bundle should be laid out.

The plugin-structure skill addresses this. It gives guidance on Claude Code plugin architecture, directory layout and best practices. It belongs to plugin-dev, the Plugin Development Toolkit, in the GitHub repository anthropics/claude-plugins-official, and its files sit under `plugins/plugin-dev/skills/plugin-structure/`.

The toolkit provides seven skills, each on one side of plugin building: hook-development, mcp-integration, plugin-structure, plugin-settings, command-development, agent-development and skill-development. Priya's question concerns how the whole plugin is arranged, so plugin-structure, which deals with plugin organization and manifest configuration, is the one of the seven that fits.